**A first responder for incidents reported in Slack**

Some incidents arrive as chat messages, such as a 10 p.m. request for an urgent fix in a team's incident channel. With Claude present in that channel as a member under its own identity, every new incident has a first responder, and the response feeds the maintenance loop and serves as memory for later incidents. The feature that adds Claude to channels this way is Claude Tag, a public beta currently offered in Slack.